When a request to delete a Claude.ai chat conversation does not succeed, the failure appears in the activity feed of the Claude Compliance API. The entry points to the chat that was meant to be deleted through `claude_chat_id`, an ID of the form "claude_chat_01HX...". Its type is `claude_chat_deletion_failed` (object name `ClaudeChatDeletionFailed`), which is separate from `claude_chat_deleted`, the type for a conversation that was deleted. To list only the failed deletion requests, filter the feed by type:

```
GET /v1/compliance/activities?activity_types[]=claude_chat_deletion_failed
```